An office manager at a landscaping firm faces a mixed heap of digitized post: invoices, permits and advertising all together. She also asked for a few envelopes to be opened earlier in the week and does not know how far along that is.

LZ Virtual Mail, the Claude Marketplace listing for the postal mail digitizing service LegalZoom Virtual Mail, addresses both problems. For the heap, it lets her organize mail in Claude with folders and tags, so invoices and permits can each be grouped. For the envelopes, it lets her check the progress of mail-handling requests, which matters because physical mail requests may require processing time. She can review mailbox status and alerts in Claude as well. The firm needs a LegalZoom Virtual Mail account, and some features depend on the account, plan and verification status.